Raúl wrote a recipe lookup tool on his Python 3.12 laptop, with a typed class in which the number of servings is optional. On the restaurant group's server, which runs Python 3.10, the line `from typing import NotRequired` fails.

When a TypedDict class is the `input_schema` of the Python Agent SDK's `tool()` decorator, keys marked `NotRequired` are left out of the schema's `required` list. Where the names come from depends on the Python version. On Python 3.11 and later, import `TypedDict` and `NotRequired` from `typing`. Python 3.10's `typing` has no `NotRequired`, so both names come from `typing_extensions`, which the SDK installs on Python 3.10. His server version reads:

```python
from typing_extensions import NotRequired, TypedDict


class RecipeArgs(TypedDict):
    dish: str
    servings: NotRequired[int]
```

Here `dish` is required and `servings` is not. He passes `RecipeArgs` as the third argument of `tool()`.